**`disableBrowserExternalNavigation` on older Claude Desktop versions**

`disableBrowserExternalNavigation`, set to `true` alongside `disableRemotePreviewScripts`, stops scripts in the Browser pane's SSH and WSL HTML previews on Claude Desktop versions before v5.1231.0; updating Desktop is the alternative.

```json
{
  "disableRemotePreviewScripts": true,
  "disableBrowserExternalNavigation": true
}
```

The cost is that users can't browse external sites on any computer that receives this key, and its effect on Cowork and chat should be checked before setting it. It offers no workaround for the file pane, where both keys need v7.37095.0 or later, so Desktop has to be updated.